**Q: I rotated the API key for one of our Claude apps gateway upstreams and updated the mounted secret. I assumed the gateway would notice on its own. Will it?**

It won't. The gateway reads the keys, tokens, and key files in an upstream's `auth` block in `gateway.yaml` at startup, so after rotating one you have to restart the gateway. Updating the mounted secret alone doesn't change what a running gateway uses.

The single exception is `identity_token_file`, the file holding your workload's OIDC JWT when a `provider: anthropic` upstream uses Workload Identity Federation. A new token written to that file takes effect without a restart. For the other upstream credentials, such as `api_key` or `oauth_token`, include a restart in your rotation procedure.